**Q: Got a sample prompt for research paper to slides in Claude.ai?**

Claude Academy's "Turn research into presentations" use case has one. It concerns a group paper on sleep quality and academic performance, to be presented in 12 minutes by 4 presenters to a mixed audience of professors and students. The prompt gives Claude three analysis jobs: extract the 3-4 most compelling findings, build a narrative that runs from problem to insights to implications, and design visual slides that simplify complex data without losing accuracy. It then names two deliverables, a Canva slide deck outline and a speaker notes document. Generating a deck you can open in Canva requires connecting the Canva connector. Swap in your own topic, timing, audience and speaker count.